Before leaving Claude Enterprise for its own cloud provider, an organization lines up two roles and one delivery channel. On the Claude side it needs an Owner or the Primary Owner, and if it wants an organization export, the Primary Owner alone can run it. On the cloud side it needs someone who administers the account, project, or subscription where inference will run. Settings must also reach devices, through an MDM profile, a bootstrap server, or the Enterprise Admin Console. These are requirements for migrating to Claude Desktop on 3P (Claude Desktop on a third-party provider).